**Guarding numeric tests against a missing settings field**

A field left out of a plugin's `.claude/plugin-name.local.md` frontmatter leaves its shell variable empty, and a comparison that expects a number can then fail:

```bash
# BAD: Fails if field missing
if [[ $MAX -gt 100 ]]; then
  # MAX might be empty!
fi

# GOOD: Provide default
MAX=${MAX:-10}
```

Setting `MAX=${MAX:-10}` gives the variable the value 10 when nothing was read. The plugin-dev plugin-settings reference for Claude Code plugins files the unguarded version under the anti-pattern it calls No Default Values.